Grader drift in the middle of a run is a hazard of eval hill-climbing even when the eval for a Claude-powered app was proven trustworthy before the first round. It takes two forms: a rubric that is subtly wrong for one feature, or a canonical answer that has gone stale. Neither produces an implausible jump in the score. The visible sign is a feature whose results refuse to move no matter what content gets added to the artifact being tuned.